Cache writes in prompt caching on Claude Opus 5 come in two durations, each with its own price per million tokens (MTok). A 5-minute cache write costs $6.25 / MTok, and a 1-hour cache write costs $10 / MTok. Both prices sit above the model's base input price of $5 / MTok: the 5-minute write by $1.25 and the 1-hour write by $5. These figures are specific to Claude Opus 5 (`claude-opus-5`).